The AngelList plugin for Claude includes tools for closes, companies, deployments and firms, each available in a get form and a list form. The pairs are `get_close` and `list_closes`, `get_company` and `list_companies`, `get_deployment` and `list_deployments`, and `get_firm` and `list_firms`. The plugin, which is built on AngelList MCP, is listed in the Claude marketplace for fund managers.